Claude Sonnet 5.6 can act as its own advisor, but Claude Sonnet 5.5 can't advise it, and neither can Claude Opus 4.8. Choosing either one, or any other model outside the accepted set, brings back a 400 error. Besides the model itself, that set covers versions 5.6, 5.5 and 5 of Claude Opus, plus versions 5.2, 5.1 and 5 of both Claude Fable and Claude Mythos. The restriction belongs to the advisor tool, a Claude API feature that is in beta.